Warning is level 2 of the four consequence levels in the Code of Conduct for Anthropic's anthropics/claude-code-action repository. It applies to a violation through a single incident or a series of actions. The person receives a warning with consequences for continued behavior and must have no interaction with the people involved for a specified period of time, including unsolicited interaction with those enforcing the Code of Conduct. The restriction covers community spaces as well as external channels like social media. Violating these terms may lead to a temporary or permanent ban.